**Q: Our CRM shows up in Zapier's app list, so I assume the build-connector skill in the Small Business plugin will count that as found and stop searching?**

Being listed isn't enough. The discovery file for that skill, in Anthropic's Small Business plugin, has Claude check for the specific trigger or action the use case needs, beyond the app's presence on Zapier. An app that is on Zapier but lacks the one action the scope requires is not a match. In that situation the skill tells Claude to say so plainly and continue to the next section of the search, which looks for a documented API from the vendor. Your CRM counts as found only if the needed trigger or action is there.